**I figured I'd run all my model and effort combos on a handful of tasks, eyeball the scores and toss the bad ones. Fine for a first cut on a Claude API latency project?**

The first cut is fine; the eyeballing is the part to replace. A measured latency search (many latency changes weighed on an eval) has such a round, the quick first pass, and two things about it are fixed in advance, under the rule that defines what counts as a difference in seconds:

1. The subset of tasks it runs on.
2. The margin under the quality bar that drops a configuration, for example the quality noise plus a few points.

Quality noise is the quality gap between two side-by-side runs of your unchanged setup.